**Worked example: one session on Claude Code 2.1.271**

A developer uses Claude Code 2.1.271 to write release notes for a project. Four features of that version come up along the way.

She begins in VS Code with an unrelated file open and doesn't want it added to her messages. The 2.1.271 extension has an Attach Open File setting, so she turns it off. The open file is no longer added. When she highlights a paragraph that she does want Claude to see, it goes along, because selected text is still attached.

Later she starts a session in a project that has hooks configured for several events. Her first prompt waits on a SessionStart hook. The spinner says that a hook is running and shows the elapsed time, as it does for SessionStart, UserPromptSubmit, PreToolUse and SessionEnd hooks since this release. She could press Esc to cancel the prompt that is waiting on the SessionStart hook, but she lets it finish.

The session is in auto mode with sandboxing, and a Bash command needs one remote host. Through the per-command `allowed_domains` value, that host is reviewed along with the command and opened for that command alone. Other hosts are refused. PowerShell and Monitor commands work the same way.

Finally the notes, written in Markdown, are published as an artifact. The file renders as a styled document page with a title header, document typography and syntax-highlighted code. The session can also watch for republishes made elsewhere, on up to 10 published artifacts at once, where the earlier limit was 5.